**Q: How do I stop my pricing agent from grabbing competitor prices off the internet?**

Don't give it web search. In the multiagent coordinator pattern of Claude Managed Agents (beta, `managed-agents-2026-04-01`), a coordinator agent delegates to specialist subagents, and each specialist is a full agent with its own model, system prompt and toolset. Limiting a role to the tools its job needs keeps it away from sources it shouldn't use.

The Claude Cookbook sales-proposal example works this way. Its `prospect_researcher` gets web search, and its `case_study_picker` can only read the local case-study library. The `pricing_modeler` sees just `pricing_rules.md` and the seat count. Because the rules file is all it has, it can't pull a competitor's list price off the web. In the Python SDK, each role's tools go in the `tools` argument of `client.beta.agents.create`.